**How to send a command in the Zoom Video SDK for Windows**

These steps follow the "Command Channel" C++ example in the Zoom plugin of Anthropic's knowledge-work-plugins repository. The command channel carries custom data between participants. In its overall flow, a sender calls `getCmdChannel()` and then `sendCommand()` or `sendCommandToAll()`, and receivers get the message in the `onCommandReceived(sender, command)` callback. The example wraps the sending side in a class named `CommandHandler`.

**1. Get the channel when it is first needed.** `CommandHandler` holds the `IZoomVideoSDK` pointer as `m_sdk` and starts with a null `IZoomVideoSDKCmdChannel*` named `m_cmdChannel`. It fetches the channel lazily on the first send and returns false if the pointer is still null.

```cpp
if (!m_cmdChannel) {
    m_cmdChannel = m_sdk->getCmdChannel();
}

if (!m_cmdChannel) {
    return false;
}
```

**2. Choose the recipient.** The command text is a `std::wstring`, passed with `c_str()`. A null user sends the command to all participants, and an `IZoomVideoSDKUser*` sends it to that one participant.

```cpp
m_cmdChannel->sendCommand(nullptr, command.c_str());  // all participants
m_cmdChannel->sendCommand(user, command.c_str());     // one participant
```

The handler's `SendToUser` method returns false straight away when its target user is null.

**3. Check the result.** `sendCommand` returns a `ZoomVideoSDKErrors` value. The example counts `ZoomVideoSDKErrors_Success` as a successful send. For any other value it prints the error code and returns false.

```cpp
ZoomVideoSDKErrors err = m_cmdChannel->sendCommand(nullptr, command.c_str());
if (err == ZoomVideoSDKErrors_Success) {
    std::wcout << L"Sent to all: " << command << std::endl;
    return true;
}

std::cout << "Send failed: " << err << std::endl;
return false;
```